**What happens if the emailed export file just stops showing up one day? Would I get an error?**

Not from the export itself. The build-connector skill in Anthropic's Small Business plugin warns that a scheduled export, where a system sends a file on a timetable, fails quietly. When the file stops arriving, nothing errors, and the data simply goes stale. For that reason the skill tells Claude to build in a check: if no file has arrived in longer than the expected interval, say so loudly. With a daily export, that means flagging a gap of more than a day.